**Q: Surely the Slack ID format tells me whether something is a group DM or a real channel?**

It doesn't. A group direct message's Slack ID has the same form as a channel's, and the Claude Tag API (beta, Claude Enterprise organizations only) has no field that marks one. What identifies it is the error message that comes back when a change to it is rejected.

You will still meet them in your data. When Claude is used in a group direct message, that use sets it up like a channel: it gets an ID, shows up in lists and can be read. You can't do that setup yourself, because a setup request for a group direct message that isn't set up returns `400`.